Self-service deflection rate concerns issues that get solved without ever entering the routing system. It is the percentage of potential tickets resolved through self-service options first, and higher values indicate effective pre-routing triage. The target is 20–30 percent, while top performers achieve 40 percent or higher. The metric might be useful whether the router behind it uses Claude or no language model at all.